Constraints are the form that extra detail should take in a Claude Tag task in Slack when a mistake would be costly to undo. They name the rules the change must respect, the checks that count as verification, and what the work must not touch:

```text
@Claude migrate the export config to the new schema. Hard rules: no behavior change, don't touch the billing module, and every old config key keeps working as an alias. Done means the full test suite passes, not only the export tests.
```

These constraints steer Claude, but they don't prevent it from taking an action.